A synced skill is one that Claude Code downloads from your claude.ai account, so removal starts on claude.ai. Turn the skill off for your account, in the same place you enabled it. Then restart Claude Code in your terminal and run `/skills` to confirm that it is gone. If it is still listed, wait 10 minutes and restart again. Deleting the skill's files manually doesn't last: the next sync downloads them again while the skill stays enabled on claude.ai.